IDs with the prefix `fdrl_` belong to federation rules in Workload Identity Federation (WIF) on Claude Platform. Each rule ties together two other resources: a federation issuer (`fdis_...`), which registers an OIDC identity provider with the organization, and a service account (`svac_...`), the non-human identity that a federated token acts as. The rule carries match conditions. When the issuer produces a JWT that satisfies those conditions, that JWT can mint a token acting as the rule's target.